# Decision guide: getting eval data onto a custom HTML page

These choices arise when generating a page other than `report.html` in the eval and hillclimb workflow of the `claude-api` skill. The flow directory is the folder holding a run's files, for example `.claude/hillclimb/<flow>/`.

**Is the page an inputs review?** Such a page presents eval inputs for a person to check. Show all of them, each complete and with its id and tags. Also print the question that the reviewer is answering, and explain that replies go in chat, by case id.

**Will browser-side script need the data?** Embedding JSON in a `<script>` block is allowed on two conditions. Replace each `<` with `\u003c`, and put values on screen through `textContent`. Do not use `innerHTML`.

**Does a value point at a file?** An id or `ref` used as a path is data and must pass a test before it is read, inlined or linked:

| Target | Decision |
|---|---|
| Regular file resolving inside the flow directory | Use it |
| Symlink | Reject |
| Path containing `..` | Reject |
| Absolute path | Reject |
| URL | Reject |

On an inputs review, the permitted directory is the one that the inputs came from.

**Is it an image to display?** Inline it as a `data:` URI. The page carries a `Content-Security-Policy` meta tag that stops embedded content from loading anything over the network, and its value is:

```
default-src 'none'; script-src 'unsafe-inline'; style-src 'unsafe-inline'; img-src data:
```

**Is it a transcript, tool result or large artifact on a results page?** Keep it as a link, subject to the same path test, because inlined copies multiply by cases x reps x rounds.